**Suggested threads in Claude Code Projects**

**Suggested threads** is the list Claude sometimes shows when it proposes threads instead of starting them. A thread is the session that works on one task in a project. Click the arrow on a suggestion to start that thread. When the list has several suggestions, a button underneath it starts them all. Projects are in public beta on Pro, Max, Ultra, Team, and Enterprise plans.